Groups listed by the Claude API's `GET /v1/compliance/groups` endpoint (List Compliance Groups) carry a label for the way they came into being, and that label is either `direct` or `scim`. A script that sorts the returned groups by creation method checks for those two strings in the `source_type` field of each object in the `data` array.